# The doc-extract Skill in Claude for Healthcare

Anthropic's Claude for Healthcare plugin, published in the GitHub repository anthropics/healthcare, includes a shared skill named doc-extract that converts documents into plain text. It accepts PDF, DOCX, XLSX, PPTX and RTF files as well as plain text, markdown and HTML. The skill is intended for moments when a binary document has to become text, for example a contract PDF or an EHR DocumentReference attachment. The plugin as a whole is experimental and is not validated for clinical use.

The design is deliberately small: one script with no state. That script reads an input file, prints JSON to stdout, and writes nothing to disk. The skill calls this arrangement PHI-safe on the grounds that it keeps no caches and creates no temp files. Any caching is the responsibility of whichever caller wants it.

Two npm packages are pulled in by a one-time `bun install` in the skill directory. The first is liteparse (`@llamaindex/liteparse`), which supplies the `lit` bin and handles PDF, DOCX, XLSX and PPTX, with OCR included. The second, rtf-to-text, handles RTF. Each result reports which extractor actually produced its text in a JSON field called `method`, whose value is one of `liteparse`, `pdftotext`, `rtf-to-text` or `passthrough`.

The extraction logic exists in two places in the repository. Besides the skill's own `scripts/extract.ts`, the contracts MCP server carries a separate copy at `servers/documents/src/extract.mjs` so that its bundle stays self-contained. A fix made in one of these files has to be ported to the other.